Claude Duet lets a user take control of its cloud browser, complete a step personally, and hand it back. While the user is in control, Claude doesn't see the page or take screenshots. Once control is handed back, Claude picks up where the user left off using a set of tools that includes screenshots. It can therefore see what is on the page at that point, including anything left in a form, and can use the account the user signed in to.